`anthropic-efs-` is a role-name prefix that the Enterprise Frontier Safeguards (EFS) bucket policy treats specially: every IAM role whose name begins with it is refused. The only exemption covers roles in the bucket's own AWS account that have no path and whose names begin with `anthropic-efs-<RoleDigest value>-`, where `RoleDigest` is the stack's 20-character identifier. Any customer role that needs the bucket, including the one that deploys the CloudFormation template, should have the prefix in neither its name nor its path.